**Headroom in a client-side image cap**

Headroom is the margin below a client-side image cap to which user-turn images are stripped when the cap is crossed. Stripping to the cap minus that margin means a crossing occurs once every N images instead of on each Claude API request. What gets stripped should be a deterministic function of the append-only history. Use such a cap only when it is unavoidable: on models with preserved thinking, such as Claude Fable 5.2 and Claude Mythos 5.1, every crossing remains an edit and costs the reasoning after it.